**Questions and answers about php-lsp for Claude Code**

*What is php-lsp?*
It is a plugin for Claude Code that provides code intelligence and diagnostics for PHP. The work is done by a language server, a program that analyzes source code on behalf of another tool.

*Which language server does it use?*
The plugin uses Intelephense, whose npm package and command are both named `intelephense`.

*Where is the plugin kept?*
Its folder is `plugins/php-lsp` in `claude-plugins-official`, Anthropic's GitHub repository for its own Claude plugins. The `/plugins` directory there is for internal plugins that Anthropic develops and maintains.

*Which files does it cover?*
The supported extension is `.php`, and no other extension is listed for the plugin.

*How is Intelephense installed?*
There are two routes, and both put the package in place globally. A developer who uses npm runs this command:

```bash
npm install -g intelephense
```

The equivalent for a developer who uses yarn is:

```bash
yarn global add intelephense
```

The two commands are alternatives, so one of them is enough. npm marks the global install with the `-g` flag, while yarn marks it with the word `global` placed before `add`.

*What else is needed after the install?*
The php-lsp plugin must be enabled in Claude Code, and `intelephense` must be on the `PATH`, meaning that the command can be found by name.